Five tools share the prefix `searchable_pdf_` in one connector listing of the Claude marketplace:

- `searchable_pdf_convert`
- `searchable_pdf_pages_left`
- `searchable_pdf_prepare_upload`
- `searchable_pdf_redo_with_ocr`
- `searchable_pdf_status`

These are the tools of a connector that adds a text layer to scanned PDFs and to PNG and JPEG images, letting their text be searched, selected and copied. The connector that provides them is named GetSearchablePDF.